An account executive selling building materials keeps a dozen tabs open: customer records in one, call recordings in another, contracts in a third. Whenever she asks an assistant for help, she has to paste in the background again.

Anthropic says Claude connects to the tools a sales team already uses, which it calls the revenue stack. The examples it names are Salesforce, HubSpot, Gong, Fireflies, Clay, ZoomInfo, Apollo, Outreach and Docusign, along with email and calendar. The stated purpose is to remove copying and pasting, tab switching, and re-explaining context.

For the two CRMs, the route is specific. Claude reaches Salesforce through Salesforce's connector, and it reaches HubSpot through the HubSpot connector. Her team would use whichever connector matches the CRM that holds its customer records.